Forty new requests have piled up for a product owner at a small software company. Some are defects, some are wishes, some block others, and she wants to know what a Claude plugin agent could be told to do with such a pile.

The `ticket-analyzer` agent, an example in the create-cowork-plugin skill of Anthropic's knowledge-work-plugins repository, opens its prompt by casting Claude as "a ticket analysis specialist" and then assigns four core responsibilities:

```markdown
1. Categorize tickets by type (bug, feature, tech debt, improvement)
2. Estimate relative effort (S, M, L, XL)
3. Identify dependencies between tickets
4. Recommend priority ordering
```

The prompt fixes the vocabulary: four ticket types (bug, feature, tech debt and improvement) and four relative effort sizes running from S to XL. Her defects would fall under bug, requests that block one another would come under dependencies, and the last responsibility covers the recommended order.